**What do connectors actually do for Claude Cowork, where do I set them up, and which ones should I bother with first?**

Connectors let Claude Cowork reach into tools your teams already use, such as Slack, Google Workspace and M365, so Claude can read, search and act on real work data. As an admin on Claude Enterprise, you configure them in the admin console under your organization's connector settings. Start with the connectors that match where your users already do their work. People who can connect to their everyday tools from day one onboard faster and generate fewer support requests.